**The tempting PHP fix that fails on beta endpoints**

Putting `X-Api-Key` in client-level `extraHeaders` looks like a quick way to satisfy a gateway once the Anthropic PHP SDK uses Claude API version `2026-10-21`. It is lost whenever a request brings `extraHeaders` of its own, as every `$client->beta` endpoint needing a beta header does. Rewrite the request instead:

```php
use Anthropic\Client;
use Psr\Http\Message\RequestInterface;
use Psr\Http\Message\ResponseInterface;

$sendXApiKey = fn (RequestInterface $request, callable $next): ResponseInterface => $next(
    $request->withoutHeader('Authorization')->withHeader('X-Api-Key', $apiKey)
);

$client = new Client(apiKey: $apiKey, requestOptions: ['middleware' => [$sendXApiKey]]);
```

The function is registered as a `middleware` in `requestOptions`.